The tres-report-advisor skill in the TRES Finance plugin for Claude Code handles "I see a balance mismatch" by asking what is mismatching. For UI vs. report, Asset Balances (`RAW_BALANCES`) is the source of truth for current balances. For on-chain vs. book, it points to Ledger Reconciliation, specifically the Historical Token/Fiat Reconciliation tabs. For current vs. previous, it points to the Previous Amount/Fiat columns of Balance Trends (`BALANCE_TRENDS`). For cost basis vs. quantity, it uses Cost Basis Stack Per Wallet to see individual lots, because the cost basis stack may differ from the current balance.